Repeating the same model, system prompt and tool list at the start of every session is unnecessary in the Claude Managed Agents beta. Those settings, along with MCP servers and skills, can be saved once in a versioned resource that describes Claude's persona and capabilities. That resource is the agent. Each new session points to it by ID, a value of the form `agent_01HqR2k7vXbZ9mNpL3wYcT8f`.